Nadia, a legal operations specialist, pastes the address of a vendor's private plugin catalog into the app and gets "Repository not found or not accessible." A coworker on an older build sees different wording for the same problem. Before Claude Desktop 20.24353.0, the message is "This marketplace could not be accessed. Private repositories are only supported using the GitHub owner/repo format."

In Claude Desktop on third-party (3P), either message means that the marketplace's host refused access or that the address is wrong. Nadia first checks the address for a mistake. If the address is right and the marketplace is private, her administrator can give users its plugins by adding the marketplace to `allowedPluginMarketplaces` together with a marketplace credential.